To reactivate a disabled Admin API key, use the Console, because no other route turns that kind of key back on. This matters for a script that re-enables keys through the Claude API. Such a script would call `POST /v1/organizations/api_keys/{api_key_id}/enable`, the Enable API Key endpoint, which handles other disabled keys but can't be used for a disabled Admin API key.